**Catching contradictions in a novel manuscript**

A publishing-tools company wants software that reads a mystery novel and flags where a character knows something too early or an alibi quietly changes. Editors say a missed contradiction matters far more to them than the price of a run.

A capability-first start fits, which means implementing with a highly capable model before worrying about efficiency. On Claude Platform that model is Claude Opus 5.6 (`claude-opus-5-6`). The approach is meant for complex tasks where intelligence matters most, and it is best for:

* complex reasoning
* scientific or mathematical applications
* tasks requiring nuanced understanding
* applications where accuracy outweighs cost
* advanced coding and high-autonomy agentic work

The manuscript checker matches three of these: reasoning, nuance and accuracy over cost. The developer builds on Claude Opus 5.6, optimizes the prompts for it, and evaluates the results against the editors' requirements.